**"Matter-specific overrides" in `matter.md`**

Matter-specific overrides is a section of the `matter.md` template in the matter-workspace skill of Anthropic's claude-for-legal product-legal plugin. It records any deviation from the practice-level playbook that applies to that matter (one client engagement) and only that matter. The template illustrates it with three sample entries:

```markdown
- [e.g., "LoL cap: client requires 24 months, not house standard 12."]
- [e.g., "Tone: relationship-preserving — counterparty is a strategic partner."]
- [e.g., "Governing law: must be English law, not Delaware."]
```